# Case study: a block on claude.com that covered too many paths and too few sessions

An administrator of Claude Code's self-hosted Agent Proxy noticed that sessions were fetching `claude.com/blog`, although no Claude Tag bundle, the configuration that allows or blocks hosts for sessions, listed it. The cause was the proxy's default. Depending on the organization and the kind of session, it forwards requests to certain Anthropic hosts with no credential added. These include `claude.com/docs`, `claude.com/blog`, and `claude.com/resources/articles` for `GET` and `HEAD` over HTTPS, the Claude Code documentation at `code.claude.com`, and `*.frame.claudeusercontent.com`. That last one is the Artifact host, which also carries pages published by people outside the organization.

The administrator added `claude.com` to a bundle as a blocked domain. A block overrides the default in the sessions that its bundle applies to, and the blog became unreachable there. So did `claude.com/docs`, because the entry had no path pattern, and such an entry blocks every path on `claude.com`.

Meanwhile, a developer's claude.ai/code session still loaded the blog. That session ran outside Slack under the developer's own claude.ai account. Sessions of that kind, cloud scheduled tasks among them, receive a bundle's block when its **Everywhere** switch is on, and the switch was off.

The administrator took three follow-up actions:

1. Turned on **Everywhere** for the bundle.
2. Looked for other bundles that allow the same host, since that overlap calls for checking which entry takes precedence.
3. Planned a request hook for hosts that have to be blocked in sessions with or without a bundle, including a check of how the hook matches hosts.